**The inbox-manager list of lines never to write**

The inbox-manager skill in Anthropic's Small Business plugin lists phrases Claude is never to put in a reply drafted for a business owner, because they reveal that someone other than the owner wrote it:

- "I hope this email finds you well"
- "Just circling back" / "Just following up" / "Touching base"
- "Per my last email"
- "I wanted to reach out"
- "Please don't hesitate to reach out"
- "At your earliest convenience"
- "As per our discussion"

If the owner's voice profile, the shared record of how the owner writes, lists its own never-dos, those take priority over this list.